**I'm new to Sprinto in Claude. Someone told me the plugin has a tool for archiving evidence requests, not just for adding evidence. Is that true?**

That's correct. The Sprinto plugin's tool list in the Claude marketplace includes `action__ARCHIVE_ORG_EVIDENCE_REQUEST`, whose name refers to archiving an organization evidence request. It sits alongside two tools named for adding evidence: `action__ADD_MANUAL_EVIDENCE` for manual evidence and `action__ADD_MONITOR_CUSTOM_EVIDENCE` for custom evidence on a monitor. Evidence comes up twice in the plugin's description, which says Sprinto helps authorized organization users search policies and evidence and also manage evidence, among other areas such as audits, controls and risks.